**What to take from `CHANGELOG.md`, and what to ignore**

`CHANGELOG.md`, found in the new archive of self-hosted Claude Managed Agents, has an entry for each release. During an upgrade, read the entry of every release later than yours to catch less common changes, paying attention to security fixes that call for replacing keys. Don't take the upgrade steps from it. The documented upgrade procedure for self-hosted Claude Managed Agents is the one to follow in place of the changelog's.